The Claude Tag Update Slack Workspace endpoint (`POST /v1/organizations/claude_tag/slack_workspaces/{id}`, beta, Claude API) performs a partial update. A setting that the request omits keeps its current value. A setting sent as null is cleared, and the workspace then inherits it. A setting sent with a value is changed to that value. Omitting a setting and sending it as null therefore have different results.